`supplier-selection`, a skill in Anthropic's StockPilot workshop (repository anthropics/cwc-workshops), states its scope in the `description` field at the top of its SKILL.md file. A SKU here is the identifier of one product in the inventory. The frontmatter reads:

```yaml
---
name: supplier-selection
description: How to rank and pick a supplier for a SKU. Load this whenever a task involves choosing a supplier, comparing quotes, or creating a purchase order.
---
```

The first sentence names the subject matter, and the second names the three kinds of task that call for loading the skill.